`helm uninstall` has to come between a failed first `helm install` and the next attempt when deploying self-hosted Claude Managed Agents on Kubernetes. The rule concerns the release whose initial install failed, for example the `cma-server` release from `kubernetes/server/chart`. Remove that release first, and only after that run the install command for the chart again.